**Switching the Claude Code chat panel's design in VS Code**

Moving between the two designs of the Claude Code chat panel and sessions list works in version 2.1.333 or later of the VS Code extension. The control is on the **User** tab of VS Code's settings: a checkbox, or, in versions before v2.1.335, a dropdown where you pick **On** (`true`) or **Off** (`false`). Every open window then needs the Command Palette command **Developer: Reload Window** to show the chosen design. The setting is named **New Look**, and searching for `claudeCode.newLook` finds it.